Delete Service Account Workspace Member does not operate on archived workspaces. If the `workspace_id` in `DELETE /v1/organizations/workspaces/{workspace_id}/service_accounts/{service_account_id}` refers to a workspace that has been archived, this beta organization endpoint of the Claude API returns HTTP 400. That outcome contrasts with the endpoint's handling of a membership that was already removed, which returns 200 because removal is idempotent.